**Rails Query: an overview**

Rails Query is a plugin in the Claude marketplace, and its maker is Lewis Buckley. Its purpose is to run database queries against the database of a Ruby on Rails application. Two conditions define its scope. The application must be on Rails 8.2 or later, and the queries are read-only, meaning that they retrieve data without changing it.

The plugin does its work through a single command:

```
rails query
```

A query can be written in either of two forms. One is ActiveRecord, the Rails layer that represents database tables as Ruby model classes. The other is SQL, the query language that the database itself accepts. A developer who thinks in terms of the app's models can use the first, and one who thinks in terms of tables and columns can use the second.

The marketplace listing for Rails Query names four further capabilities:

- **Schema and model introspection.** Introspection means examining structure, in this case the database schema and the app's models.
- **EXPLAIN.** This is the database statement that reports how a query would be executed.
- **Pagination.** Results are divided into pages instead of arriving as one long set.
- **Remote execution via Kamal.** Kamal is the deployment tool through which the plugin runs queries remotely.

All of these fall within the plugin's stated scope of read-only work on a Rails 8.2+ app's database.